Two reviewers at a gaming studio worked the same batch of flagged messages. Ken submitted that nothing broke policy. An hour later Lena disagreed, sent the opposite conclusion, and got a 400 error back. She wants to know whether her request was malformed or whether something else happened.

The error body answers that. Lena called Respond to Review Case, a beta endpoint of the Claude API that sends an organization's conclusion on a compliance review case (a record of messages Anthropic flagged). When the case is already closed with a different response, or closed with no response at all, the endpoint returns a 400 with `case_closed` in `error.details.error_code`.

Here, Ken's answer closed the case, only the first response counts, and a closed case can't be reopened. Lena's tool can check for `case_closed` and report that the case is finished. Resending Ken's exact field values would return 200 and change nothing.